**Q: Tunneled MCP server unreachable from my Managed Agent session. Network, cert, or config? No idea how to narrow it down.**

Those guesses line up with how Anthropic's troubleshooting documentation for MCP tunnels on Claude Platform is scoped: it addresses connectivity issues, TLS issues, and routing issues. MCP tunnels are in research preview, and access must be requested.

On a Helm deployment, read the pod logs first:

```bash
kubectl -n mcp-tunnel logs deploy/mcp-tunnel -c mcp-proxy
kubectl -n mcp-tunnel logs deploy/mcp-tunnel -c cloudflared
```

For connectivity, the cluster needs outbound access to `api.anthropic.com` (443 TCP) and the tunnel edge (7844 TCP and UDP). For TLS, monitoring certificate expiry remains your responsibility even when the chart automates renewal. For routing, `<route>` in `https://<route>.<your-tunnel-domain>/<path>` is a key from `gateway.config.routes`.